An API key can be left out when configuring the Chat SDK × Claude Managed Agents quickstart in anthropics/claude-quickstarts: once `ant auth login` has been run, the SDK discovers the CLI credentials, so `ANTHROPIC_API_KEY` is not required. The IDs of the analyst agent and its sandbox environment cannot be skipped. `npm run setup` prints them, and they go in as `CLAUDE_AGENT_ID` and `CLAUDE_ENVIRONMENT_ID`. The npm scripts load all settings through `--env-file-if-exists` from the project's `.env` file.